**If the model is the one calling MCP tools, does that mean it can send an email or change a file with no say from me?**

Not necessarily. In the Model Context Protocol (MCP), tools are functions that the model calls and the server runs, and they may require user consent before they execute. That consent step helps ensure that users stay in control of the actions a model takes.

Note the word "may": consent before execution is something a tool can be subject to, so you shouldn't assume every call prompts you. Where consent is required, a tool such as `sendEmail` needs your approval prior to running, even though the model requested it.